Someone writing a terminal helper for data cleanup wants three things on screen: what the agent says, which tool it is using, and a clear ending so the program exits.

Events streamed from a Claude Managed Agents (beta) session, a running agent instance, are told apart by `event.type`. An `agent.message` has `event.content` blocks, and text blocks hold `block.text`. An `agent.tool_use` names the tool in `event.name`, for example `write` or `bash`. A `session.status_idle` means the agent has finished. In the Python SDK, inside the block where `stream` was opened with `client.beta.sessions.events.stream(session.id)` and the user message was sent:

```python
for event in stream:
    match event.type:
        case "agent.message":
            for block in event.content:
                if block.type == "text":
                    print(block.text, end="")
        case "agent.tool_use":
            print(f"\n[Using tool: {event.name}]")
        case "session.status_idle":
            print("\n\nAgent finished.")
            break
```

The `break` on the idle event ends the loop.